**Migration memo: taking a thinking workload to another platform or Claude model**

A team that relies on thinking, where Claude reasons through a problem before it answers, plans to change both its hosting and its model. Four checks decide what has to be redone.

*Is the feature on the target platform?* Thinking is stable on all seven of these:

- Claude API
- Claude Platform on AWS
- Amazon Bedrock
- Amazon Bedrock (bedrock-runtime)
- Claude Models on Google Cloud (Anthropic managed)
- Claude Models on Google Cloud (Google managed)
- Microsoft Foundry

It is also eligible for zero data retention (ZDR), with restrictions that apply to Covered Models.

*Does the target model think?* The supported IDs, by family:

| Family | Model IDs |
| --- | --- |
| Fable | `claude-fable-5-2`, `claude-fable-5-1`, `claude-fable-5` |
| Mythos | `claude-mythos-5-2`, `claude-mythos-5-1`, `claude-mythos-5`, `claude-mythos-preview` |
| Opus | `claude-opus-5-6`, `claude-opus-5-5`, `claude-opus-5`, `claude-opus-4-8`, `claude-opus-4-7`, `claude-opus-4-6`, `claude-opus-4-5-20251101` |
| Sonnet | `claude-sonnet-5-6`, `claude-sonnet-5-5`, `claude-sonnet-5`, `claude-sonnet-4-6` |
| Haiku | `claude-haiku-5-5`, `claude-haiku-4-5-20251001` |

*Which prices go into the estimate?* Only the new model's ordinary input and output token prices are needed, since no separate thinking price exists. Tokens spent on fresh reasoning take the output rate, visible or hidden. Thinking blocks from previous turns that remain in the context take the input rate.

*Will the history cost the same number of tokens?* It might not. Whether earlier thinking blocks are kept varies from model to model, and a block that the API strips or drops carries no charge. A conversation moved between a model that keeps those blocks and one that doesn't can therefore show different input counts on later turns, so look up the target model's behavior before reusing an old multi-turn forecast.